**Q: I like the terminal version of the MCP Inspector, but my server needs custom headers and my own OAuth client ID. Can I pass those on the command line, or do I have to give up and use another client?**

You can stay in the MCP Inspector TUI, since it accepts flags for both needs.

To describe an ad-hoc server (one specified on the command line), it takes the Inspector's shared server-selection flags: `--server-url`, `--transport`, `--header`, `-e`, and `--cwd`. It also takes `--protocol-era` for an ad-hoc server.

For OAuth, it accepts the OAuth client flags: `--client-id`, `--client-secret`, `--client-metadata-url`, `--client-config`, and `--callback-url`.

In your case, the relevant ones alongside `--tui` are `--header` and `--client-id`.